`description` is a required string field in the YAML frontmatter at the top of a custom skill's `SKILL.md` file. It states two things: what the skill does and when to use it. Claude reads this text to decide when to load the skill. The field holds up to 1,024 characters, which is the limit set in the Agent Skills specification that skills follow.

```markdown
---
name: brand-guidelines
description: Apply Acme Corp brand guidelines to presentations and documents, including official colors, fonts, and logo usage.
---
```